**Setting expectations: what a Claude Academy integration can promise stakeholders**

Before agreeing to requirements, an engineer should know where the Admin API's Claude Academy enrollments endpoint is a good fit and where it has gaps. The endpoint lists enrollments, meaning members' records in individual courses. It is open to Claude Enterprise organizations only, excluding any with HIPAA readiness enabled.

**Requests that fit.** The endpoint suits putting completions into a learning management system, lining completed courses up against an internal list of departments or teams, and recognizing badge earners. Each record in the response's `data` holds what those jobs need:

- the member in `actor`, with `user_id` and `email_address` when `actor.type` is `user_actor`
- the course in `course_id` and `course_title`
- a `status` object
- the timestamps `created_at`, `updated_at` and `badge_issued_at`

The response also includes a `next_page` field.

**A request that needs no integration.** Someone who only wants to view the organization's report can open **Org reports** in Claude Academy without any code.

**A result to explain in advance.** An empty `data` array means that no enrollments count toward the organization.

**Promises to withhold from an incremental sync.** A job that reads only changes through the `updated_at_gte` filter has blind spots, so it can't guarantee these:

- *"Departed staff vanish from the report."* When a member leaves the organization, or deletes their Claude Academy data, the enrollment exits the list and the filter gives no notice.
- *"Returning staff reappear."* A rejoining member's enrollment might not be returned.
- *"Emails and titles stay current."* A changed email address or course title might not bring the enrollment back in the results.